# Glossary: Claude Managed Agents terms from December 8 and 9, 2026

**`always_allow`.** The value that API responses began showing on December 9, 2026 for custom tools that have no permission policy. Because of this addition, the `ant` CLI had to be updated before the next `ant apply`.

**`always_ask`.** A permission policy for custom tools under which you approve each call yourself.

**`async_tools`.** A setting supplied when a session is created. Async tools launched in beta for Managed Agents on December 9, 2026, and they let the agent keep working and respond to your messages while its tool calls run. Enabling them changes how the client answers tool calls.

```json
{"async_tools": {"type": "enabled"}}
```

**`auto`.** A permission policy for custom tools under which the server checks each call.

**Permission policy (custom tools).** A rule, added on December 9, 2026, that determines how calls to a custom tool are allowed. Your application must run only the calls that are allowed.

**Workload authorization grant (Claude API).** A part of agent identity that launched in beta on December 8, 2026 for Managed Agents on the Claude API. The agent calls an OAuth-protected MCP server as itself, and you have no secret to store. Using grants required requesting access at https://claude.com/form/workload-authorization-grants.

**Workload authorization grant (self-hosted).** The counterpart added in beta to self-hosted Managed Agents on December 9, 2026, also within agent identity. Your server can obtain an OAuth access token for each agent instead of using a token that you supply, which lets agents call MCP servers that an authorization server protects.